**I put an LLM check on `UserPromptSubmit` in Claude Code and figured a failed check would be passed to Claude so it could carry on. Instead everything stopped. Did I misconfigure it?**

Nothing is misconfigured; that event works this way. When a prompt hook (`type: "prompt"`) returns `ok: false` on `UserPromptSubmit`, the turn ends and the reason appears as a warning line. Two other events share this behavior: `PostToolBatch` and `UserPromptExpansion`. All three end the turn on `decision: "block"` regardless of `continue`, so that output field doesn't keep the turn alive. Other events differ: `Stop` feeds the reason back to Claude and continues unless the response also sets `impossible: true`, and `PreToolUse` and `PostToolUse` continue when you set `continueOnBlock: true`.